**Why earlier sessions don't appear on claude.ai after moving to Claude Enterprise**

A user who opens claude.ai looking for sessions from the cloud provider version of Claude Desktop won't find them, since those sessions remain local and aren't synced. Their content reaches Anthropic when the user continues one. The user's account does receive uploaded skills, plugin marketplaces, added memory, added instructions, and the tool on/off switches for local MCP servers, desktop extensions excepted. Standard usage data is sent as well. This is the data flow of the Claude Desktop migration to Claude Enterprise.